The agent ID that Claude receives when it spawns a Claude Code subagent is the address to use once the subagent's name has passed to a newer agent. While the earlier agent is still running, Claude reaches it by placing that ID, not the reused name, in the `to` field of the `SendMessage` tool.